**Troubleshooting: finding a procedure code with Claude's ICD-10 connector**

*Problem.* A coder using the ICD-10 Codes connector in Claude needs the code for a laparoscopic appendectomy and is searching by that everyday name.

*Cause.* Inpatient procedures are coded in ICD-10-PCS (Procedure Coding System), which uses standardized terminology rather than common procedure names. Procedure searches with the `search_codes` tool should therefore use anatomical terms and root operations, such as "appendix" and "resection".

*Fix 1: translate the name into PCS terms.* "Percutaneous endoscopic" is the term for laparoscopic procedures. A suitable prompt is: "What ICD-10-PCS codes exist for laparoscopic appendectomy? Search procedures for 'appendix' and 'percutaneous endoscopic'".

*Fix 2: search by prefix.* Besides descriptions, `search_codes` accepts an exact code or a prefix. "0DT" opens up the gastrointestinal resection procedures. For coronary artery bypass graft, try: "Find procedure codes for coronary artery bypass graft by searching code prefix '021'".

*Fix 3: browse by body system.* The `get_by_body_system` tool retrieves ICD-10-PCS codes for an anatomical system from its body system character, which is usually the second character of the code. "D" selects Gastrointestinal and "0" selects Central Nervous System.

*Related problem.* A diagnosis search by description, such as "diabetes", does not list the category code "E11". This is the default behavior: description searches in `search_codes` return only HIPAA-valid codes and exclude category headers, the grouping codes that cannot be billed. To explore that code family, search by the prefix "E11".